**Q: Our developers already use AI to write code, and they're much faster. Why would we need a playbook on top of that?**

Fast code generation is the situation that Claude Academy's AI-native SDLC playbook starts from. Organizations have begun using AI to write code at a speed that would have been unthinkable a year earlier, but the processes surrounding that code have not changed at the same pace. The playbook addresses that gap. It looks at the whole software development lifecycle (SDLC), meaning the path from idea to production, and covers planning, design, building, testing, deploying and maintaining. Writing code belongs to only one of those six stages, so speeding it up leaves five others to consider.